**`delta.text` is missing on some Claude stream events. Which field should I read?**

*Worked fine for plain chat. After adding tools and thinking, my handler hits deltas with no `text` key.*

Check `delta.type` first, because the payload field depends on it. Every `content_block_delta` event in the Messages API carries a typed `delta` that updates the content block at the event's `index`. The types include these four:

- `text_delta` puts reply text in `text`.
- `input_json_delta` puts a piece of a tool call's input in `partial_json`.
- `thinking_delta` puts thinking text in `thinking`.
- `signature_delta` puts a thinking block's signature in `signature`.

Of these, only the first uses `text`. Branch on the type, read the matching field, and apply it to the block whose position in the final `content` array equals `index`.